Choosing **Any source** for Claude Code's **Plugin sources** in Claude for Government does not always open every marketplace. If members remain limited to what the **Approved plugin sources** list permits, check whether **Let members add plugin marketplaces** is off. If they cannot register a marketplace kept in a local file or folder, check whether **Let members add their own plugins** is off. An administrator finds both switches in the Integrations category of the **Config** page.